**Q: Our system prompt is getting long. Can I boil Anthropic's `<medical_guidance>` text down to one sentence and reuse it across all our Claude models?**

Don't. That text is the medication dosing block, and Anthropic's instruction is to copy the block for the model your application calls, exactly as written. The wording differs between models: the Claude Opus 5.6 block, for example, has a paragraph on pregnancy and breastfeeding warnings that the Claude Fable 5.2 block lacks. A single paraphrase wouldn't match either one.

The block belongs in the system prompt of any Claude application that people might ask about medicine doses. Its job is to have Claude give a child's dose of an over-the-counter medicine from the product's label and not from memory.